Finding a past decision, an action item or the context of an earlier conversation means searching through meeting history. Linking that history to AI tools so these things are "easy to find and use" is the purpose that the Claude Marketplace listing gives for one plugin, and that plugin is Krisp.